**One of my MCP tool arguments has accented characters, and it has to go in a header. Do I percent-encode it like a URL?**

No, use Base64. Under MCP Streamable HTTP (protocol version 2026-07-28), tool parameters marked `x-mcp-header` travel in `Mcp-Param-{Name}` headers. RFC 9110 limits header field values to visible ASCII (0x21-0x7E), space (0x20) and horizontal tab (0x09). When a value can't be safely written as plain ASCII, the client MUST Base64-encode its UTF-8 representation and send it in this form:

```text
Mcp-Param-{Name}: =?base64?{Base64EncodedValue}?=
```

Non-ASCII characters like yours are one trigger. Control characters are another, and so is whitespace at the start or end of the value, even though a space is otherwise an allowed character.